Dmitri, a freelance web developer, is tired of remembering to summon Claude by name each time something happens in a client's repository. He wants the work to start by itself when GitHub fires an event.

Claude Code Action, published at anthropics/claude-code-action, handles this with Automation Mode, also known as agent mode. It turns on automatically once the workflow step includes a `prompt` input. The trigger can be any GitHub event, provided that `prompt` is present, and execution is direct: nobody has to write an @claude mention.

All Dmitri changes is the step's inputs, adding a line such as this under `with:`:

```yaml
prompt: "Review this PR"
```

No separate mode setting is involved. Agent mode is documented in docs/experimental.md, where a note says experimental features are considered unstable, are not supported for production use, and can change or disappear at any time.